A comment appears under a blog tutorial in which Anneliese builds a chess-openings coach that shows the book passage behind every tip. The reader writes: "Nice pattern. What is its HIPAA status?" Anneliese wants to reply accurately.

The tutorial is built on citations, a Claude API feature that attaches the supporting passage from a supplied document to each claim Claude makes. Its HIPAA status is Eligible, so an application that needs HIPAA readiness can use it. The endpoint to which that status applies is `/v1/messages`, the Messages API, which the Python SDK calls through `client.messages.create`.

That is also where citations are switched on: the request's `document` block carries `"citations": {"enabled": True}`. Her reply adds that every model supports citations in the Messages API and that Claude Managed Agents does not offer the feature.